For twenty minutes a developer has searched an agent's definition for somewhere to switch on running commentary. The product is a grant-application helper for small charities, built on Claude Managed Agents, and staff want to know which step it has reached.

No such switch exists there. The commentary in question is progress updates, the notes Claude writes between tool calls for whoever is watching. They are shown through `thinking.display`, and an agent in Managed Agents has no `thinking` field, so it has no display setting.

Staying on Managed Agents, the developer follows the agent's progress with session events. The display setting is available only on the Messages API, where it is in beta on select models such as Claude Opus 5.6: `thinking.display` is set to `"updates"`, and each request carries the beta header `thinking-display-updates-2026-08-18`.